The founder of a small game studio has an Atlassian Cloud token ready and wants Claude to help with bug tickets in team channels. She has opened the admin settings but can't tell which menu starts the setup.

The place to go is Claude Tag's list of connectors, which has a **Jira & Confluence** entry for Atlassian Cloud. The steps are:

1. Go to **Organization settings > Claude Tag > Claude's connectors**.
2. Click **Add** and select **Jira & Confluence**.
3. Leave **Paste an API key** selected.
4. Click **Continue to Jira & Confluence**.

The connect form follows, where she enters the account email, the token (created without scopes), and her site's hostname. The first credential added for a service from this tab is on in every workspace and channel once saved. Self-hosted Atlassian Data Center isn't covered by this entry.